An operations team is building one assistant to reach all of its internal systems, and the developer has a spreadsheet of 30 tool servers plus a few dozen labels to tag the assistant with. Before writing the configuration, it helps to check the limits on an agent in Claude Managed Agents (beta, header `managed-agents-2026-04-01`). An agent is the object created by CreateAgent.

One agent can have at most 256 entries in `tools`, 500 in `skills` and 20 in `mcp_servers`, the array of MCP servers it connects to. Each MCP server name must be unique. The `metadata` object takes at most 16 key-value pairs, with keys up to 64 characters and values up to 512 characters.

So 30 servers exceed what a single agent accepts, and the labels must be trimmed to 16 pairs:

```json
"metadata": { "team": "operations" }
```